# Code review: an MCP server smoke test

The pull request adds this script, which runs the MCP Inspector CLI against a stdio server:

```bash
mcp-inspector --cli node build/index.js --method tools/list
mcp-inspector --cli node build/index.js --method tools/call --tool-name search \
  --tool-arg query=mcp > out.json
grep -q isError out.json && exit 1
```

**Drop the `grep`.** When `tools/call` returns `isError: true`, the CLI still prints the payload but exits `5` with the code `tool_is_error` in its error envelope, the JSON line it writes to stderr. Chaining with `&&` already stops at a failed call. Exit `5` means that the server said no, and it also covers a tool that wasn't found (`tool_not_found`) and a JSON-RPC error reply (`server_error`), such as an unknown prompt or a method the server lacks.

**Read fields, not messages.** If the script later needs the JSON-RPC error, a `server_error` envelope carries `jsonRpcCode`, plus `jsonRpcData` when the server sent it. An `oauth_error` envelope similarly exposes the authorization server's `oauthError` and `oauthErrorDescription`.

**Gate on the schemas.** Adding `--strict` to `tools/list` turns its schema portability check into a gate, and an error-severity portability problem in a tool schema exits `6`.

Suggested version:

```bash
mcp-inspector --cli node build/index.js --method tools/list --strict &&
mcp-inspector --cli node build/index.js --method tools/call --tool-name search \
  --tool-arg query=mcp > out.json
```

**For the follow-up.** The author plans to add an `--app-info` probe. That probe exits `2` when it finds no MCP App on the tool, so the script should handle `2` separately from `5` and `6`.